**Investment Update versus executive summary: Page 1 of an initiation report**

The report template in the initiating-coverage skill, part of the equity-research plugin in Anthropic's `anthropics/financial-services` repository, labels Page 1 the most important page of an equity research initiation report. It also distinguishes that page from a traditional executive summary.

| Question | What the template rejects | What the template requires |
|---|---|---|
| Type of page | A traditional executive summary | An "Investment Update" or "Company Update" |
| Format | The traditional summary format | A specific institutional format used by professional equity research firms |

The required format has fixed parts in fixed positions. A rating box and the research analysts' details sit at top left. A stock price performance chart, numbered Figure 1, sits at top right. The main content consists of a gray header bar and 3-4 detailed bullets, and a financial and valuation metrics table occupies the bottom of the page.

Two of these parts come with detailed specifications. Figure 1 is a line chart of the company's stock price over 12-24 months, shown with a benchmark comparison. Like every chart in the report, it needs a figure number and a source line, for instance "Source: Company data, [Firm Name] estimates."

Each bullet is marked with the ■ character and opens with a bold topic header that captures the main point. After the header come 3-5 sentences of explanation containing specific numbers, comparisons and analysis. The fourth bullet is optional.